**Code exchanges refused, and the Console offers only deletion?**

*Hi all! Nobody can finish linking to our product. The app page says the service account no longer exists and shows a **Delete app** button. Do I click it and start over?*

There's no need to delete. In Linked billing (beta), that message appears when the operator service account, which bills customers for the app, has been archived. `auth.claude.com` refuses code exchanges only until the app has a new operator. Recovery means unlinking each customer in the Console, creating another service account, selecting it on the **Client authentication** tab, and having customers link again.

One case you can't fix yourself: if the app's default workspace is archived too, the Console can't select a new service account, so contact Anthropic support.